**Adding tabs, comments and files in Fibery**

Chart, metric and table tabs, three kinds of comments, and files can each be added to a Fibery workspace through a named tool. The eight tools, ordered as tabs, then comments, then files, are:

```
add_chart_tab
add_metric_tab
add_table_tab
add_comment
add_inline_comments
add_suggestion_comments
add_file_from_url
attach_files
```

Claude gets access to them through the Fibery plugin, whose tool list is published in the Claude marketplace.